**Q: We granted roles straight to Claude Tag's federated identity in Google Cloud, no service account. Is it fine to let it sign JWTs or fetch access tokens?**

It isn't. In a Claude Tag Google Cloud connection without a service account, the federated identity shouldn't receive any permission that mints credentials. Examples are `iam.serviceAccounts.getAccessToken`, `iam.serviceAccounts.signJwt`, and the ability to create service account keys. With any of these, Claude could obtain a Google credential that works outside Claude.

There's one deliberate exception, and it belongs to the other form of the connection. When Claude acts as a dedicated service account, the setup grants one such permission on purpose, on that one service account. In your form, with roles granted directly on each resource, grant none of them.